Code review at a drone parts reseller keeps stalling on one comment: everything in the new stock agent is annotated as a bare `dict` or `list`, so readers cannot tell a tool definition from a chat message.

Anthropic's Python inventory agent, which runs `claude-opus-5-6` with thinking and tools on the Claude API, offers a pattern to copy. It builds the client with `anthropic.Anthropic()` and uses four type annotations:

```python
client = anthropic.Anthropic()

get_record: ToolParam = {
    "name": "get_record",
    "description": "Get a product or supplier record by ID.",
    "input_schema": {
        "type": "object",
        "properties": {"id": {"type": "string"}},
        "required": ["id"],
    },
}
messages: list[MessageParam] = []

def send() -> Message: ...

results: list[ToolResultBlockParam] = []
```

`ToolParam` marks the tool definition, `list[MessageParam]` the conversation history, and `Message` the response that a request returns. The tool results sent back after each round of calls are a `list[ToolResultBlockParam]`.